An analytics engineer at a logistics company spends his afternoons copying queries out of a chat window, running them against the company's Snowflake warehouse, and pasting the results back. Each follow-up question repeats the loop, and he keeps having to explain which tables and columns exist.

Claude's Data plugin removes that manual step once a data warehouse is connected to it. The plugin's marketplace listing names Snowflake, Databricks and BigQuery, and it also accepts any SQL-compatible database. After the connection is made, Claude queries the warehouse directly. It also explores schemas, which are the structures of tables and columns in a database, and it iterates on analyses end-to-end. For this engineer, connecting Snowflake means that Claude runs the follow-up query itself instead of waiting for pasted results.